After a tidy-up, an administrator at a property management company renamed the place where an agent keeps tenant preferences. An existing session still shows the old label, and a colleague suggests forcing a new folder location to fix it.

This is expected behavior for a memory store attached to a Claude Managed Agents session (beta API). In the session object's `resources` array, the store's `name` and `description` are snapshotted at attach time. Later edits to the store's name do not propagate to that resource, so the old display name stays.

The colleague's idea is not available either. The `mount_path`, which is the filesystem path where the store is mounted in the session container, is output-only and is derived from the store's name, for example `/mnt/memory/user-preferences`. Code that needs the location should read `mount_path` from the session object.